Zoom Video SDK BYOS (Bring Your Own Storage), which saves cloud recordings straight to Amazon S3, has three prerequisites in the guide shipped with the Zoom plugin for Claude. The first is a Video SDK account with the Cloud Recording add-on plan, which Universal Credit plans include. The second is an AWS account with administrator access. The third is an Amazon S3 bucket, which the first setup step creates as a private bucket with "Block all public access" enabled.